**How to investigate a drop in cache reads with Claude's cache diagnostics**

When `usage.cache_read_input_tokens` falls on Messages API traffic, that number tells you only that the prompt cache was not read. Cache diagnostics supplies the other half: send a `diagnostics` object whose `previous_message_id` is the prior response's `id`, and the response's `diagnostics` field says whether the request itself was different. Use both together, in this order.

1. **Skip the opening turn.** With `previous_message_id: null`, the `diagnostics` field comes back `null` every time, and cache reads are usually zero because the entry is just being created. Begin your analysis on a turn that passed an actual `id`.

2. **Keep both requests in one place.** They must share an organization and a workspace, or you get `previous_message_not_found`. Claude API users can verify this through the `anthropic-workspace-id` response header on both responses. On Claude Models on Google Cloud (Anthropic managed), the workspace ID appears in the request URL, so compare the two URLs.

3. **Look for a named change.** If `cache_miss_reason.type` is `model_changed`, `system_changed`, `tools_changed` or `messages_changed` and reads are low, correct the part of the request that the type identifies.

4. **Allow for an incomplete answer.** The feature is best-effort, and your request goes through regardless of what diagnostics can determine. You may see `cache_miss_reason: null` if the comparison was still in progress, or `unavailable` if no information could be given. One cause of `unavailable` is the comparison horizon: in a very long conversation, a lone change far down the message list might not be located precisely.